A backend developer at an online education company had sketched a project that needed several pieces: ordinary calls to Claude, file handling, batch jobs, and agents that use tools and run code. His company bought its services through Amazon Web Services (AWS), so he had to check whether each piece was available by that route.

Claude Platform on AWS gives AWS customers the full Claude Platform, and Anthropic lists what that covers:

- the Messages API
- the Files API
- the Message Batches API
- Claude Managed Agents
- Agent Skills
- tool use
- code execution

Every item in his sketch matched an entry on the list. He would authenticate with AWS IAM, and the usage would appear on a single AWS invoice.